**Q: With several AI tools on offer at Canva, how much did people actually want Claude?**

They wanted it enough that demand for Claude licenses quickly outpaced supply, according to Anthropic's customer story about Canva. The company ran a multi-vendor environment, meaning employees were offered AI tools from more than one provider, and Claude stood out there as a "go-to tool" for many of them. Samantha Garrett, who heads Canva's internal AI Solutions team, said at the time of the story that "Claude has been an extremely popular choice over the last six months." She also recalled the shortage directly: "We had people begging for Claude accounts—literally."